Moderators of a board game forum triage flagged posts with an agent on the Claude API. Some posts contain made-up tags in angle brackets, dressed up to resemble official output. The same agent also edits the forum's theme files, which are full of real HTML.

For the posts, the application should escape angle brackets before putting the text in a tool result, replacing `<` with `&lt;` and `>` with `&gt;`. In Python:

```python
def escape_brackets(text: str) -> str:
    return text.replace("<", "&lt;").replace(">", "&gt;")
```

The theme files are the exception. Text that Claude must see exactly, such as source code that it edits, stays unescaped. Escaping lowers the risk of prompt injection from third-party text without removing it, so any risky step that needs a moderator's approval is still enforced in the forum's own code.